# The Four Layers of a Zoom Contact Center Integration

The partner-built Zoom plugin in Anthropic's knowledge-work-plugins GitHub repository is a Claude plugin for planning, building, and debugging Zoom integrations. Under `skills/contact-center` it includes a document titled "Contact Center Architecture and Lifecycle," which defines a stable architecture pattern intended to work across Zoom Contact Center app, web, and mobile integrations. The pattern divides an integration into four layers.

**Integration Surface.** The first layer is where the integration runs, and it has three options. One is a Zoom Contact Center App, which is a webview embedded in the Zoom client. Another is the Web SDK/Campaign SDK on external sites. The third is the Android/iOS native SDK.

**Engagement State Layer.** The second layer tracks the engagement in progress. It holds the current `engagementId`, which identifies the engagement, along with the engagement status and any draft data scoped to that engagement. The status takes one of four values: `start`, `hold`, `resume`, or `end`.

**Channel Service Layer.** The third layer contains the channels that an integration can launch. There are four: Chat, Video, ZVA, and Scheduled Callback.

**Persistence Layer.** The fourth layer determines where state is kept, and it has two parts. The first is a transient state cache kept per engagement, which can be frontend local storage or a backend session store. The second is backend persistence for long-running workflows and compliance logging, and the document marks this part as optional.

Read from top to bottom, the layers answer four separate questions about a Zoom Contact Center integration: where it runs, what it knows about the current engagement, which channel it offers, and where its state is stored.